**Retrying draw calls with exponential backoff in the Zoom Layers API**

Five attempts by default, with a pause that starts at 200 milliseconds and doubles after each failure, make up the fallback that the Zoom plugin's Layers API reference offers when Camera Mode draw calls run before the Chromium Embedded Framework (CEF) is ready. The delay after failed attempt `i` is `200 * Math.pow(2, i)` milliseconds. If the final attempt also fails, the error is thrown again to the caller. Listening for `onRenderedAppOpened` remains the reference's best approach; this retry logic lives in the helper `drawWithRetry(drawFn, maxRetries = 5)`.

```javascript
if (i === maxRetries - 1) throw error;
await new Promise(r => setTimeout(r, 200 * Math.pow(2, i)));
```